To show that modernized code behaves like the legacy code it replaces, the code-modernization plugin for Claude Code runs an independent check. The tests are run again from a clean state, the canary belonging to the user is run again too, and inputs that nobody has used are tried. Version 1.0.0 of the plugin calls this "independent proof" and provides it through the `modernize-verify` command.